`onUserVideoStatusChanged` is the Zoom Video SDK for Windows callback in which an app should subscribe to a user's video. The singleton hierarchy guide in the Zoom plugin of Anthropic's knowledge-work-plugins repository marks `onUserJoin` as the wrong place for this. When `onUserJoin` fires, the user's video may not be ready yet, and `subscribeWithView` can fail with error 2.

```cpp
// WRONG - user's video may not be ready yet
void onUserJoin(..., userList) {
    user->GetVideoCanvas()->subscribeWithView(hwnd, ...);  // Error 2!
}
```